**Where is the HIPAA option for Claude Platform on AWS? I don't see a card for it in the Claude Console.**

HIPAA readiness is offered on Claude Platform on AWS, and turning it on in the Claude Console has three prerequisites. Your organization must hold an active private offer for Claude Platform on AWS, it must have no Zero Data Retention (ZDR) arrangement, and you must sign in to the Claude Console with the Admin role.

Timing might also explain the missing option. Once you accept the private offer, a day or more can pass before the **HIPAA compliance** card shows up. If the card remains absent, or your organization falls short of the prerequisites, reach out to your Anthropic account representative or the Anthropic sales team.